# Incident Notes: The Developer Mac That Never Ran Its Session

**What happened.** An engineer started a self-hosted Claude Managed Agents worker (beta) on a new Mac and created a session with a memory store attached. The session stayed idle, and its events showed no error.

**Cause.** The worker places each store in a directory under `/mnt/memory`. The engineer had created `/System/Volumes/Data/mnt/memory` but had never defined `/mnt`, which on macOS must be a symbolic link because the root volume is read-only. Unable to create the store's directory, the worker failed the work item. On macOS that failure leaves an idle session and no error event.

**Repair.** We inspected the configuration with `cat -et /etc/synthetic.conf`, which prints tabs as `^I` and line ends as `$`. It showed one unrelated entry with no closing `$`, so we ended that line before appending ours:

```bash
echo | sudo tee -a /etc/synthetic.conf
printf 'mnt\tSystem/Volumes/Data/mnt\n' | sudo tee -a /etc/synthetic.conf
sudo /System/Library/Filesystems/apfs.fs/Contents/Resources/apfs.util -t
```

The last command made the link without a restart, and `ls -ld /mnt /mnt/memory` confirmed both the link and the worker's ownership.

**Rules added to the runbook.**

- Run the `printf` command a single time; repeating it appends duplicates. It creates the file when absent.
- Omit it if `mnt^ISystem/Volumes/Data/mnt$` is present.
- Halt if some other line starts with `mnt`, since `/mnt` is already defined by something else.
- Remember that macOS volumes are case-insensitive by default, so memory paths differing only in case collide. Anthropic recommends a case-sensitive filesystem.